**Is the claude-api skill Python and TypeScript only?**

*We're a C# and PHP shop, plus some cURL scripts. I assumed we'd be second-class.*

That assumption is wrong. The `claude-api` skill, the Agent Skill that supplies Claude with Claude API reference material, gives seven languages the same coverage: Python, TypeScript, C#, Go, Java, PHP and Ruby. For each one it covers the Messages API SDK, the tool runner (beta), and Claude Managed Agents (beta), which is Anthropic's hosted surface for server-managed stateful agents.

cURL is the eighth entry and the only one that differs. The skill covers the Messages API and Managed Agents (beta) for cURL, but the tool runner is not applicable there.